A developer on a fitness-coaching app tries to open the Claude Console and lands on a Google page titled "Access blocked" with the code `admin_policy_enforced`. A coworker gets the same page with `access_not_configured`.

Their project uses Claude Models on Google Cloud (Anthropic managed), the Claude API run by Anthropic and reached through Google Cloud. Google shows this page, with an error code such as those two, to a person it blocks from the Claude Console, which it treats as a third-party app. The page can carry a message from the administrator or offer a way to request access.

The fix belongs to the Google Workspace or Cloud Identity administrator, who allows the Claude Console app under **Security > Access and data control > API controls** in the Google Admin console. Changes can take up to 24 hours to take effect, so the block might outlast the fix for a while.